**The fix is done but won't push**

Contractor Yusuf cloned a client's GitHub repository and ran `claude --cloud`. Because the Claude GitHub App isn't installed on that repository, Claude Code uploaded a bundle of his local copy. The cloud session fixed the bug, but it couldn't push the branch back to GitHub.

Uploading code and pushing code depend on different things. The bundle came from Yusuf's machine, while a push goes to the remote. A Claude Code cloud session created from a bundle can push back to a GitHub remote only when the user's GitHub connection has push access to that repository.

The GitHub connection is the access granted either by authorizing the Claude GitHub App or by running `/web-setup`, which sends the local `gh` CLI token. Yusuf needs that connection to have push access to the client's repository.